# Briefing: the Slack × Claude Managed Agents example has a new home

Claude Managed Agents is Anthropic's hosted runtime for stateful, tool-using agents. A developer defines an agent and a sandboxed environment once, then runs them in sessions that persist files, tool state and conversation across turns. One example built on it, Slack × Claude Managed Agents, used to sit in the `managed_agents/slack` directory of the anthropics/claude-cookbooks repository on GitHub.

**Where it went.** The example now lives in the Claude Quickstarts repository, `anthropics/claude-quickstarts`, under `managed-agents/slack`. The new directory name uses a hyphen where the cookbooks directory used an underscore.

**Why it moved.** The README left at the old location explains that the example is a runnable app rather than a notebook, and that runnable apps belong in claude-quickstarts. The notebook demos remain in claude-cookbooks, and `slack_data_bot.ipynb` is one of them.

**What it means for existing installations.** That README states that the app behaves the same after the move. It lists three changes for people who set up the old version:

1. How the agent and environment are defined and created.
2. The route that receives the Anthropic webhook.
3. The file from which configuration is read.

**Where the old code is.** Commit `a97b9a2` of anthropics/claude-cookbooks holds the last version of the app's code that lived in that repository, in the `managed_agents/slack` directory.